**My GKE cluster runs kube-dns, and I'm installing the Claude Managed Agents sandbox chart. How do I know whether the node-local cache is on, and what do I configure if it is?**

List the system pods. A kube-dns cluster runs NodeLocal DNSCache if `node-local-dns` pods appear:

```bash
kubectl -n kube-system get pods
```

New Standard clusters have this setup by default. If yours does, print the upstream address:

```bash
kubectl -n kube-system get svc kube-dns-upstream -o jsonpath='{.spec.clusterIP}'
```

Then add a top-level setting to `cma-values.yaml`, the values file for the `cma-sandboxes` Helm chart for Claude Managed Agents (beta). Replace `<address>` with the printed value:

```yaml
gke: {dns: nodeLocalCache, kubeDnsUpstreamIP: <address>}
```

If kube-dns runs without the cache, no `gke` setting is necessary.